**Worked example: exporting Claude Code telemetry directly to a collector**

A platform team runs the Claude apps gateway and wants sessions signed in through `/login` to send telemetry to `https://otel-collector.example.com:4318` without passing through the gateway's relay. Developers' machines run Claude Code v2.1.265 or later, which direct export requires; older clients keep using the relay.

The endpoint goes in the `env` block of a managed policy, the settings that the gateway applies by identity provider group. What else the block needs depends on whether the gateway already pushes telemetry variables, which it does when `telemetry.forward_to` and `listen.public_url` are both set.

**Case 1: the gateway pushes them, and its destinations enable only metrics.** The policy's endpoint overrides the pushed `<public_url>`. The team also wants logs, which no `forward_to` destination enables, so it sets that one selector:

```yaml
env:
  OTEL_EXPORTER_OTLP_ENDPOINT: https://otel-collector.example.com:4318
  OTEL_LOGS_EXPORTER: otlp
```

**Case 2: the gateway pushes nothing.** The policy supplies enablement, selectors, and protocol:

```yaml
env:
  OTEL_EXPORTER_OTLP_ENDPOINT: https://otel-collector.example.com:4318
  CLAUDE_CODE_ENABLE_TELEMETRY: "1"
  OTEL_METRICS_EXPORTER: otlp
  OTEL_LOGS_EXPORTER: otlp
  OTEL_TRACES_EXPORTER: none
  OTEL_EXPORTER_OTLP_PROTOCOL: http/protobuf
```

In both cases Claude Code appends `/v1/metrics`, `/v1/logs`, or `/v1/traces` to the base URL and exports over OTLP/HTTP. Logs can carry full Bash commands, tool inputs, and file paths.

The collector requires authentication, so the team adds `OTEL_EXPORTER_OTLP_HEADERS` to the same block. The developer's gateway session token is never sent to this collector. After the rollout, each developer sees the security approval dialog and must approve the endpoint before an interactive session applies it.